**`ClaudeSDKClient`: query and receive loop**

`ClaudeSDKClient` is the Python Claude Agent SDK client that runs the agent loop in the Claude Cookbook notebook "The observability agent" (September 12, 2025). It is opened with `async with`, takes a prompt through `agent.query()`, and yields messages from `agent.receive_response()`, which the notebook appends to a list. The last message's `result` attribute holds the final answer.

```python
from claude_agent_sdk import ClaudeAgentOptions, ClaudeSDKClient

prompt = "Analyze the CI health for facebook/react repository."
messages = []
async with ClaudeSDKClient(
    options=ClaudeAgentOptions(model="claude-opus-5-5")
) as agent:
    await agent.query(prompt)
    async for msg in agent.receive_response():
        messages.append(msg)

print(messages[-1].result)
```